**Q: I administer a third-party deployment of Claude Desktop. One of our managed local MCP servers needs environment variables. Can a program of ours supply them?**

Yes. Claude Desktop v1.21459.0 (2026-07-14) added two subfields to `managedMcpServers` for third-party (3P) deployments: `envHelper` and `envHelperTtlSec`. They let a managed stdio server, meaning a local MCP server, load its environment variables from a helper executable that the administrator provides. Keep the scope in mind: the release described this for managed stdio servers, listed it among the 3P changes, and the helper executable is something you supply as the admin. Both names are subfields of `managedMcpServers`, not top-level keys.